Someone who takes over a colleague's spreadsheet often finds formulas that point to other formulas, assumptions tucked away on different tabs, and undocumented calculations that cascade through the file. Extending such a model requires understanding how it works first. Claude can explain the formulas and structure and then add new data without abandoning the original logic. Claude Academy walks through this workflow in a 15-minute Finance use case titled "Understand and extend an inherited spreadsheet."